# What an untrusted project can still do in Claude Code

Workspace trust is the approval you give Claude Code for a folder, normally through a trust dialog. Before that approval exists, Claude Code applies only part of what the project configures. Sessions commonly start in this state in two ways. In the first, you open an interactive terminal session outside any git repository, inside a subfolder of a folder you trusted, so only the parent has your approval. In the second, you run `claude -p` or the SDK, which show no trust dialog, in a repository you haven't trusted or, outside a repository, in a folder you haven't trusted directly.

Some configuration is active in both cases. Hooks in the project's settings files are used, and so are the `env` block, helper commands such as `apiKeyHelper`, and a project skill's hooks and `allowed-tools`. An untrusted repository can therefore still run commands on your machine.

Other configuration waits. The `permissions.allow` rules and `additionalDirectories` in `.claude/settings.json` are held back. With only the parent trusted, the trust dialog appears again and accepting it activates them. Under `claude -p` or the SDK they stay inactive, and Claude Code writes a `this workspace has not been trusted` warning to stderr.

A third group is skipped in both cases: frontmatter hooks in a project subagent, a project `@skills-dir` plugin, and `extraKnownMarketplaces` entries that come from the repository or from an `--add-dir` directory. When you trusted only the parent folder, Claude Code offers no dialog for these items.